**Questions a buyer might ask about bid recommendations in Claude for Manufacturing**

These answers describe the plugin's supplier-quote-request skill.

*What does a recommendation take into account?*
It weighs the price at each quantity break, the first-order total, the lead time measured against the buyer's first article date, any clause exceptions, the supplier's approval status and single-source exposure.

*Can a supplier that is not confirmed as approved be recommended?*
It can, on one condition. A supplier marked `not_confirmed_approved` may be recommended only if its requalification is named as a condition.

*What if one supplier is absent from the comparison?*
The skill tells Claude to say so right beside the recommendation.

*A bid does not mention one of the mandated clauses. Is that acceptance?*
It is not. The clause is *not stated*, which means neither accepted nor refused, and the bid stays *provisional* rather than *ready for buyer review*.

*What if the bid objects to a clause instead?*
An exception stays open until the buyer accepts it, and the bid is provisional in the meantime.

*How does the recommendation come back to the buyer?*
The reply ends by asking, *"Pursue <supplier>, look into the alternatives, or ask the suppliers to clarify?"* An answer shows a preference about what happens next. It is never treated as a selection or an award.

*May the buyer choose a bid other than the recommended one?*
Yes, and the skill has that decision recorded without argument. The record carries `follows_recommendation: false`, plus the buyer's reason when one was given.

*Whose name goes on the decision?*
The `decided_by` field takes the name the buyer supplies, as given. It is not verified and does not need to be. If the buyer supplied no name, Claude is told to ask for one.